`to_relative_coordinates(462, 653.5, 1075, 1520)` converts a table corner that Claude returned for a 1075x1520 A4 page image. A standard-resolution-tier Claude model processes that page at 924x1307, which the companion helper `resized_size` computes. Dividing by 924 and 1307 gives relative values, and multiplying those by the original dimensions yields (537.5, 760.0). In Python:

```python
def to_relative_coordinates(x, y, original_width, original_height,
                            max_edge=1568, max_tokens=1568):
    resized_w, resized_h = resized_size(  # (924, 1307) here
        original_width, original_height, max_edge, max_tokens
    )
    return (x / resized_w, y / resized_h)

rel_x, rel_y = to_relative_coordinates(462, 653.5, 1075, 1520)
print((rel_x * 1075, rel_y * 1520))  # (537.5, 760.0)
```